**Which struct do I pass as the third argument to `NewToolRunner` for a Claude Managed Agents session in Go, and what goes in it?**

Pass an `anthropic.SessionToolRunnerOptions` value. It configures the session tool runner, which executes a session's allowed custom tool calls for you:

```go
opts := anthropic.SessionToolRunnerOptions{
    Tools:   []anthropic.BetaTool{runTests},
    MaxIdle: anthropic.Ptr(time.Duration(0)),
}
runner := client.Beta.Sessions.Events.NewToolRunner(runCtx, session.ID, opts)
```

`Tools` is a slice of `anthropic.BetaTool` listing the custom tools that the runner should run. Here `runTests` is one such tool, and `runCtx` is the cancellable context shared with your event loop. `MaxIdle` is the idle timeout, given as a pointer to a `time.Duration`. Setting it to a zero duration through `anthropic.Ptr(time.Duration(0))` means that there is no idle timeout at all.